Every morning a product manager's research agent repeats yesterday's searches and reopens documents it has already digested. She has tried trimming long conversations, but each new session still begins knowing nothing.

Compaction and tool-result clearing act on the current context, so neither helps when a session starts with an empty window. The Claude API's memory tool (`memory_20250818`) addresses that case. Claude saves files under `/memories` through tool calls that the application executes, and a later session reads them.

The Claude Cookbook context engineering notebook (March 20, 2026) recorded the cost of having no notes. Session 2, given an empty `/memories` directory, searched again and read all eight review documents, including the four that Session 1 had already read. It finished after 9 turns with a peak context of 333,977 tokens. Her fix is to enable the tool and give each morning's session the storage that the previous session wrote to.